**New to this. What am I looking at in the `tools` list when I archive a Managed Agents agent on Bedrock?**

Anthropic's example response for the beta Archive Agent endpoint for Claude Managed Agents on Amazon Bedrock lists two toolsets. One has the type `agent_toolset_20260401`. The other has the type `mcp_toolset` and names its MCP (Model Context Protocol) server in `mcp_server_name`:

```json
{
  "configs": [],
  "default_config": {
    "enabled": true,
    "permission_policy": {
      "type": "always_ask"
    }
  },
  "mcp_server_name": "example-mcp",
  "type": "mcp_toolset"
}
```

Both entries share the `configs` array, empty in the sample, and a `default_config` object. That object contains `enabled`, set to `true`, and a `permission_policy` such as `{"type": "always_ask"}`. Only the `mcp_toolset` entry includes `mcp_server_name`.